Claude Tag's memory in a Slack group DM is limited to that conversation. Claude keeps notes for the group DM, which is a direct message among several people, and those are the only notes it reads while working there. The workspace notes are left alone: from a group DM, Claude neither reads them nor adds anything to them.